# Workshop handout: place each proposal, then schedule it

Participants sort proposed speedups for an insurance-quote assistant on the Claude API. The sorting question is always the same: what does this change risk?

- Request and display settings aim to leave the model's abilities as they are.
- Loop and output changes alter what the model sees or writes.
- Tradeoffs give up dollars, capability or answers in exchange for seconds.

| Proposal | Group | Reason |
|---|---|---|
| Stream the response | Request and display | Targets the visible wait |
| Remove prompt sections that quoting never uses | Loop and output | The model sees less |
| Send damage photos at the resolution the task needs | Loop and output | Input tokens change |
| Serve the policy booklet through a tool that returns one page or a few fields | Loop and output | The rest stays out of context |
| Let Claude query the rate table as a file in a sandbox with code execution | Loop and output | Tabular data leaves the prompt |
| Lower effort or turn thinking off | Tradeoff | Capability is exchanged for time |

**Scheduling.** The loop and output group consists of input tokens, the agent loop and output tokens. Unless the user's request or the profile sets an order, it is tested second. Tradeoffs follow it: fast mode, effort, model choice, thinking off and limits on the longest task.

**Discussion points.** Two more trimming moves belong in the middle group: auditing instructions, skills and tool descriptions written for older models, and context editing for long conversations. Every input change here can add a call, add tokens elsewhere or cause extra fetching turns, so each one waits on the eval.